**Three Google Ads Skills in HireOtto Marketing Skills, Compared**

Among the nine marketing skills in HireOtto Marketing Skills, a Claude marketplace plugin made by HireOtto, three carry Google Ads in their names. HireOtto describes them with different verbs and different subjects: one audits, one checks and one reviews.

**google-ads-account-health** is the audit. It examines account structure, campaign settings, Quality Score, match types, negative keywords, geography, device performance and Search visibility. Its description names no time period.

**google-ads-daily-ops** is the operational check. It looks at delivery interruptions, spend changes, serving diagnostics and shared-budget pacing, and it is meant for daily or short-period operational reviews.

**google-ads-weekly-optimization** is the review of mature Google Ads performance. It also covers search terms, keyword and ad opportunities, Search visibility and prioritized optimization candidates.

| Skill | Action | Topics that only its description names |
|---|---|---|
| `google-ads-account-health` | Audit | Quality Score, match types, negative keywords, geography, device performance |
| `google-ads-daily-ops` | Check | Delivery interruptions, spend changes, shared-budget pacing |
| `google-ads-weekly-optimization` | Review | Search terms, keyword and ad opportunities, prioritized optimization candidates |

Search visibility is a point of overlap, since the account health audit and the weekly optimization review both list it, while the description of the daily operations check does not. Shared-budget pacing runs the other way and is named only for `google-ads-daily-ops`.

Google Ads is one of several products that the plugin covers. Its workflows also extend to LinkedIn Ads, GA4 (Google Analytics 4), Search Console and Google Tag Manager.